# How to Restore Code Safely After an Experiment in Claude Code

Checkpoints, Claude Code's restore points for files Claude edits, let you try a different implementation without losing your starting point, test variations of a feature, and back out of edits that broke something. These steps help a restore remove what you intend.

1. **Protect your own work.** Check whether you, or another session, changed a file after the checkpoint you plan to return to. If Claude used its file editing tools on that file in this conversation, restoring code can discard those outside changes. Commit the file or copy it first. Files that Claude's editing tools never touched are left alone.

2. **Consider shell output in tracked files.** Once Claude has edited a file with its file editing tools, `/rewind` also undoes later changes that Bash commands made to it. Save any script-generated changes in such a file that you want to keep.

3. **Open the menu.** Run `/rewind`, then select the prompt you want to return to.

4. **Choose the action.** **Restore code** reverts files and keeps the conversation. **Restore code and conversation** reverts both.

5. **Read any warning.** With either option, tracked paths that are symlinks or hard links are skipped, and Claude Code shows `Restored the code, but skipped N files`. Those files retain their current contents.

6. **Handle skipped links by hand.** To undo the session's changes to a skipped symlink or hard link, edit the file yourself or ask Claude to reverse the edit.